An old secret value can remain in use at the self-hosted Agent Proxy for Claude Code for as long as one timer interval after rotation or revocation, when secrets are copied into files from a manager other than AWS Secrets Manager or Google Cloud Secret Manager. Repeated "try again later" fetch failures stretch that window further. The timer belongs to a separate root service, never the proxy's unit, which also runs at boot ahead of the proxy's start. What that service runs is the root-owned script that copies the secrets.